Even a model whose ID is the same on both sides needs a mapping when a self-hosted Claude Managed Agents server uses the `gateway` provider, because the server refuses any model that lacks one. The entry then repeats the ID, with the gateway's side in quotes:

```yaml
model_map:
  claude-sonnet-5: "claude-sonnet-5"
```

Add a line like this for every model ID that an agent can name, giving the ID that your model gateway expects. The setting's full path is `inference.gateway.model_map`.